A product lead hears that her team's prompts and responses would be analyzed for signs of abuse, and she asks whether they would also be used to improve the vendor's AI. Under Enterprise Frontier Safeguards (EFS), Anthropic's guarantee reads: "We never train on your data." Inputs and outputs are used only for automated safety monitoring, the layer that looks for patterns of misuse across many requests. They are never used for model training, and never for training classifiers, the real-time safeguards that screen individual requests for potential harm. This is one of three EFS guarantees. The other two are zero data retention, under which neither Anthropic nor the cloud provider retains the data, and no operator human review of inputs and outputs.